"View history" is the cell history option in Claude Sheets, the spreadsheet built into Claude that is in beta on Pro, Max, Ultra, Team, and Enterprise plans. Right-click a cell and select it to see recent edits to that cell or its row. It also shows who made each of those edits and when.